A bakery's order-scaling tool needs a Python call to Claude Opus 5.6 that goes through even when reasoning from earlier turns has gone stale. Stale here means failing the prefix check: `system`, `tools`, or an earlier message changed after Claude produced a thinking block. The Python SDK's beta client handles this with adaptive thinking and `"drop_block"`:

```python
client = anthropic.Anthropic()

response = client.beta.messages.create(
    model="claude-opus-5-6",
    max_tokens=16000,
    thinking={
        "type": "adaptive",
        "block_binding": {"prefix_mismatch_behavior": "drop_block"},
    },
    messages=[{"role": "user", "content": "Scale 450 g of flour by 3.5."}],
    betas=["thinking-binding-controls-2026-08-01"],
)

print(len(response.input_transformations or []))
```

The beta header adds both the setting and the `input_transformations` array. This run prints 0, which is expected: a first turn sends no earlier thinking back. Dropping blocks can cost more, so `"drop_block"` suits recovering a conversation after a 400 error, not hiding errors on every conversation.